# Worked example: one thread in fast mode with Claude Tag

An engineer named Priya is debugging a failed deploy with Claude Tag, the Slack version of Claude. Her company is on the Enterprise plan, where fast mode is off by default, as it is on Team. An Owner allowed it last week through the single setting that Claude Code and Claude in Slack share.

**The thread opens.** Priya tags Claude in her team's channel. The session runs at standard speed on a Sonnet model, the channel's default. The Owner's change didn't alter how sessions begin, and no channel-level option would have started this one in fast mode.

**She asks for speed.** Priya holds no admin role and needs none, since anyone able to message Claude in the channel can send the command:

```
@Claude !fast
```

Two things follow. Output comes faster at a higher cost per token. And because the thread wasn't on an Opus model, it moves to the newest Opus model among those her organization allows.

**She turns it off.** Once the deploy is fixed, she ends fast mode with `!fast off`. The model does not revert to Sonnet; the thread remains on the Opus model that `!fast` selected. The footer of Claude's next reply names the model that handled it, which lets her confirm this.

**The bill.** The fast portion of this channel thread is charged to the organization like other channel work, at fast mode rates. A colleague who opens a new thread in the same channel gets standard speed until someone sends `!fast` there.